**Human Design: the plugin's description compared with its skill's description**

The marketplace listing for the Human Design plugin describes it twice, once for the plugin as a whole and once for the one skill it includes, `human-design`. Both descriptions use the same phrase for the goal, interfaces that "look made by a person for the product, not generated", but they stress different things.

| Topic | Plugin description | `human-design` skill description |
|---|---|---|
| Targets | Sites, web apps, desktop, iOS, Android and stores | Marketing sites, web apps, desktop and mobile apps, online stores |
| Identity | A design identity per project | A design identity derived from the subject |

On targets, each wording is more specific in a different place. The plugin description names iOS and Android where the skill says only mobile apps, while the skill specifies marketing sites and online stores where the plugin says sites and stores.

For identity, the two statements fit together: the plugin promises one identity for each project, and the skill says that the identity is drawn from the subject. The skill description also names the work itself, which is to design and build interfaces.

The plugin description lists five further features claimed for Human Design: colour suited to the business domain, every interaction state, real photographs, scroll motion at no cost to speed or SEO (search engine optimisation), and Chrome renders that measure the result.